AWS Marketplace takes over billing when you move to Claude Platform on AWS. Charges there are expressed in Claude Consumption Units, which replace prepaid credits as the way usage is billed. The Claude Console remains the place for setting spend limits. While a transition is in progress, the two organizations are billed separately, and the one you are leaving continues with its current billing.